A developer is building a coding assistant for a team chat app. Users type things like "read the README from the anthropics/anthropic-sdk-python repository" and never paste a link. The developer's first idea is a lookup table that maps project names to addresses, which would need constant upkeep.

Claude Platform covers this case when two tools are enabled together in a Messages API request. The web search tool finds pages, and the web fetch tool retrieves the full content of a webpage or PDF. When both are present and the user names a specific page or document without a URL, Claude uses web search to locate it and then fetches the result.

The pairing works because web fetch can only retrieve URLs that have already appeared in the conversation context, and previous web search results are an allowed source. Add both a `web_search` tool and a `web_fetch` tool to the request's `tools` array.